**Bundled resources, the "Unlimited" level**

Bundled resources are the third level of progressive disclosure, the three-level system by which Claude skills load their content. The skill-creator guide in the plugin-dev plugin (anthropics/claude-plugins-official) assigns word counts to the first two levels, about 100 words for metadata and under 5k words for the SKILL.md body, but marks the third "Unlimited". Its footnote gives the reason: "Unlimited because scripts can be executed without reading into context window."